**Q: My understanding is that the hiring-review skill in claude-for-legal looks up the exempt salary thresholds fresh instead of using a fixed number. Is that so?**

That's correct. Under the heading "Research before calling exemption," the hiring-review skill in Anthropic's employment-legal plugin tells Claude to identify the currently operative salary thresholds, both federal and state, along with the duties test or tests that apply to the role. This has to happen before Claude calls an exemption.

The skill notes two complications: several states index their thresholds annually, and several have thresholds tiered by employer size. Claude is told to cite primary sources and to verify currency, meaning to confirm that what it found is still in force.